**What does a `CLAUDE_CODE_SHELL_PREFIX` wrapper receive?**

*Writing one now. One argument or many?*

One. Claude Code gives the wrapper each shell command as a single shell-quoted string in `$1`, and the wrapper is expected to re-evaluate that string. The command's words are not split across `$1`, `$2` and onward.

This applies to the shell commands that the variable wraps, which are the ones Claude runs on your behalf: Bash tool calls, hooks, and the start commands of stdio MCP servers, among others.

Don't copy the pattern from a corporate launcher built for `CLAUDE_CODE_PROCESS_WRAPPER`. That variable wraps Claude Code's own processes and delivers separate argv tokens for the launcher to `exec`, so a script designed around it won't function as a shell prefix wrapper.